**Creating and managing subagents in Claude Code from 2.1.198**

To create or manage a subagent in Claude Code 2.1.198, either ask Claude to do it or make the edits by hand under `.claude/agents/`. These are the two options that the changelog gives for that release. They are spelled out there because the version took away the wizard that had been opened with the `/agents` command.